**I put every built-in tool name in `disallowedTools`. Why can Claude still use tools?**

*I spread `BUILTIN_TOOL_NAMES` into the deny list in my TypeScript Agent SDK app, expecting a session with no tools.*

That constant isn't exhaustive. `BUILTIN_TOOL_NAMES`, which is alpha and requires Agent SDK v0.3.301 or later, omits MCP tools and some built-in tools, and Claude can still use whatever it omits. To deny every tool, set `disallowedTools` to the wildcard `["*"]`:

```typescript
import { query } from "@anthropic-ai/claude-agent-sdk";

for await (const message of query({
  prompt: "Hello",
  options: { disallowedTools: ["*"] },
})) {
  console.log(message);
}
```